A poor agent score does not always point to a weak model. The cause may be a prompt template that loses some context, a retry policy that quits early, a step or turn budget set too tight, or a tool the agent was never given. To work out which layer is responsible, keep the model constant and change the scaffold around it, or do the reverse, wherever that is practical. Anthropic's eval-audit-and-sweep skill makes this part of its Phase 1 audit checklist, in the check on separating scaffold limitations from model limitations.